**Q: I've avoided `disableNonessentialServices` because it kills Mermaid diagrams and charts in artifacts. Still true? Also, what does Claude Desktop do with a garbled `sshTransport` value?**

The first concern is out of date. In Claude Desktop v2.37337.1 (2026-10-13), the managed configuration key `disableNonessentialServices` stopped turning off Chart.js, Grid.js and Mermaid in artifacts. Those three libraries began to come with the app, so artifacts that use them were no longer switched off by that key.

The same release settled your second question. For `sshTransport`, which is a beta key, a value that could not be read began to count as `builtin`. If you meant another value, such as `system-openssh`, make sure that it is written correctly.